**Tool recaps in a Claude API system prompt**

A tool recap is prose in the system prompt that restates the tools available to the model, such as a paragraph repeating each tool's name and parameters. In a Claude API request, such recaps should be deleted. The tool schemas, which are the definitions supplied in the request's `tools`, already render into the request. A second description in `system` only inflates the prompt prefix, the opening portion of the input, and so adds input tokens for information that is already there.